A freight-quoting company's back end has to present a signed JWT to `auth.claude.com`, and a new engineer has spent a morning searching for the Anthropic endpoint that would hand one out.

He is looking on the wrong side. In Claude Platform OAuth (beta), that JWT, called a client assertion, comes from the identity provider, and the identity provider is never Anthropic. The term means a service in the company's own infrastructure with two jobs: it signs short-lived JWTs for the back end, and it publishes its public keys as a JSON Web Key Set (JWKS).

The identity provider, not the app, issues and signs the assertion, and the assertion's `iss` claim is that provider's issuer. The back end sends the JWT as `client_assertion` in the request body. `auth.claude.com` then checks it against the keys registered for that issuer and against the app's settings.